Each time a player asks an esports coaching bot something, the backend appends a line with the tokens remaining. On the following request it recomputes that line, and the earlier message goes out with a new number or without the line.

On Claude Fable 5.2 this is a history edit. Preserved thinking means the Claude API records every preceding message in a `thinking` block's `signature` and requires a match when the block is replayed. The model's reasoning came after a user turn that contained the line, so removing or rebuilding it loses the later reasoning (`drop_block`) or fails the request (`error`).

During code review, the developer should hunt for anything attached to a user turn for one request only, including reminders, status lines and token counts, and check what the next request does with it. Integrations that change nothing already sent never trip the check.